**`repeat` and image resizing: two handler duties under the computer use toolset**

`repeat` is an optional field of the `key` member in `computer_toolset_20260801`, Claude's computer use toolset, and it takes a count from 1 to 100. A migrated handler has to honor it, since one that skips unrecognized fields would press the key a single time. Image handling changes in the same upgrade. The toolset does not downscale a screenshot or zoom image that exceeds the model's image limits, and rejects it instead. The application resizes each image before returning it and continues to scale Claude's coordinates back to the real screen.